`crossSessionInbound` governs inbound cross-session messages in Claude Code. When an organization's managed settings, the policy it deploys to developer machines, contain this key with an invalid value, Claude Code treats it as `refuse`. That is the key's most restrictive value, so inbound cross-session messages are refused until the value is fixed. The developer also sees a warning about it.